**Three recommended strings for answering `wait`**

The answer to a `wait` call, in async tools on the Claude Messages API, tells Claude how the wait ended. Anthropic recommends this `content`, and the API doesn't check it:

| The message with the answer | `content` |
| --- | --- |
| Has a late result, running or final | `A result arrived.` |
| Has none, and leaves a call running | `No news. The wait ended after {seconds} seconds.` |
| Has none, and leaves no call running | `No call is running.` |

Replace `{seconds}` with the whole seconds that you held the call, or `0` if you didn't hold it.